An engineering director at a logistics firm has been asked to find written guidance on bringing AI into every step of how her teams make software, not only the coding step. She also wants to know who wrote it and when. "The AI-native SDLC playbook" fits the request. It is an Anthropic guide written by Louis Claxton and dated August 21, 2026, and it covers three products: Claude Enterprise, Claude Code and Claude Tag. SDLC stands for software development lifecycle, the process that takes software from idea to production. The guide presents best practices from Anthropic's Applied AI team, inspired by work with customers, for integrating Claude across each stage of that lifecycle. She can read it on claude.com, where it is listed as a 40-minute read, or download the PDF version to read offline or share with her team.